**Is Claude Code chat-only, or can I use it in shell pipelines and CI like a normal Unix tool?**

The Claude Code CLI is composable and follows the Unix philosophy. Using `claude -p`, you can pipe input into it, run it in CI, or chain it with other tools:

```bash
# Analyze recent log output
tail -200 app.log | claude -p "Slack me if you see any anomalies"

# Automate translations in CI
claude -p "translate new strings into French and raise a PR for review"

# Bulk operations across files
git diff main --name-only | claude -p "review these changed files for security issues"
```

The first command feeds it the last 200 lines of a log, the second runs a translation job without piped input, and the third passes along the names of files that differ from `main`.